**When I fetch a Zoom recording and get redirected, I should keep sending my auth headers, correct?**

Correct. The rest-api skill of the partner-built Zoom plugin, in Anthropic's knowledge-work-plugins repository, advises following redirects and keeping the auth headers when downloading recordings through the Zoom REST API. Authentication for the `download_url` and redirects are among the common forum asks that it lists on this topic. The skill's answer pattern has one more piece, which concerns what starts the download: use webhooks as the trigger. That matches its broader webhook advice, which recommends an event-driven architecture over polling.